**Q: What does the ID of a Claude-generated file look like in the Compliance API, and can I read anything out of it?**

The ID appears as the `id` field of `GeneratedFileRetrieveResponse`, the metadata object that the Claude Compliance API returns for a file the assistant created via tool use. It is a string, and Anthropic's documentation gives `claude_gen_file_abc123` as an example of its form. The documentation also calls the ID opaque, so treat it as a whole value rather than parsing it for meaning. For information about the file, read the object's other fields, such as `filename` for the display name or `claude_chat_id` for the chat it belongs to.